`claude doctor` shows which individual eligibility check failed when Claude Code reports "Remote Control isn't enabled for this account". Remote Control connects claude.ai/code or the Claude mobile app to a session on your machine, and that error means the availability check for your signed-in account came back off. Run the command in your shell to see the specific check behind the result:

```bash
claude doctor
```